Seeing only one server for a moment is normal when autoscaling comes back on in self-hosted Claude Managed Agents on Kubernetes. It happens after stopped servers were started with `--set server.autoscaling.enabled=false --set server.replicas=2` and the server's `helm upgrade` is rerun with those options removed. A conflict message from Helm during this restart is a different matter and calls for action: apply the fix for `.spec.replicas` conflicts.